**Retrying network failures: exit 4 versus exit 12**

*My wrapper retries the MCP Inspector CLI on anything that looks network-related. It loops pointlessly on exit 12. Aren't 4 and 12 basically the same?*

They are different failures. Exit `4` means the server was unreachable: a DNS problem, a refused connection, a timeout or `fetch failed`. It also covers a Server Card (the JSON document describing a remote server, passed with `--server-card`) that couldn't be fetched, with code `server_card_unavailable`.

Exit `12`, code `fetch_refused`, means the CLI's destination guard refused a URL. That happens for a link-local or cloud-metadata address, a non-http(s) scheme, or a redirect it won't follow. Unlike `4`, a retry repeats it, so take `12` out of your retry rule and look at the URL.